# Which Claude Platform thinking example should you start from?

Thinking lets Claude reason through a problem before it answers. Claude Platform offers two examples of the feature, and they serve different needs.

**You want users to watch reasoning appear.** Begin with "Streaming thinking summaries". This example shows a summary of Claude's thinking while it arrives and presents the answer afterward. It suits a chat or assistant interface, where your app can stream the summary and display it ahead of the reply. Keep in mind that the streamed text is a summary that a different model writes from Claude's full thinking, and that no `display` value gives you the raw version.

**You want an agent that reasons while it uses tools.** Pick "Build an agent that thinks across tool calls". Its subject is a small inventory agent, which reasons between one tool call and the next and retains its reasoning from turn to turn. The same ability is open to your own Claude agents that use thinking. During a tool loop you must send thinking blocks back to the API, and in other turns doing so is recommended.

**You need both.** For a tool-using agent with a user interface, read the two examples together. One concerns what the user sees during a stream, and the other concerns how reasoning continues across tool calls and turns.

**Your task is a lookup or a short label.** Neither example is likely to change much for you. Such tasks gain little from thinking, which helps most with math, coding, analysis, and agent work and adds no facts that Claude lacks.